Hardware that operates in the real world needs a model with three abilities, according to Nicole Maffeo: reasoning under uncertainty, maintaining long-running context and communicating clearly with humans. She said Claude stands out on these points. Her company also holds that cheaper, more capable models make the surrounding physical devices more important, so it regards hardware as AI's next big wave. That company is Gambit Robotics, the kitchen device maker she co-founded, profiled in an Anthropic case study.